# Initial events in the `anthropic_beta_deployments` data source

The Anthropic Terraform provider, installed from the source address `anthropics/anthropic`, manages an Anthropic organization and its Claude Managed Agents resources as code. The provider is public beta software, and breaking changes may require configuration updates. Its `anthropic_beta_deployments` data source returns deployments in a list called `items`. Each deployment carries `initial_events`, a read-only list of the events sent to each session immediately after creation.

An entry in `items.initial_events` has three nested read-only attributes: `system_message`, `user_define_outcome` and `user_message`.

**System messages.** The attribute `system_message.content` lists system content blocks to append. These blocks are text-only. A block has a `text` attribute, and inside it a string that is also named `text` holds the text content, so the full path ends in `content.text.text`.

**Outcome definitions.** The `user_define_outcome` event is made of three read-only attributes of different types. The `description` attribute is a String, `max_iterations` is a Number, and `rubric` is a nested set of attributes.

**User messages.** The attribute `user_message.content` is an array of content blocks for the user message. It has three nested block types, `document`, `image` and `text`.

The two message events therefore share the attribute name `content` but differ in range. System content is limited to text, while user content also has block types for documents and images. The outcome event has no top-level `content` list; its three attributes sit directly under `user_define_outcome`.